An agent version in Claude Managed Agents (beta) is a fixed snapshot of an agent, the reusable object on which the model, system prompt and tools are set. Versions are immutable. When an update changes the agent, for example by replacing its system prompt, the platform creates a new version and the earlier one stays as it was. Go SDK code makes such a change with `client.Beta.Agents.Update`.